`ClaudeRunnersBelowFloor`, the fixed-fleet Prometheus alert for lost runners in Claude Code self-hosted environments (public beta on Team and Enterprise plans), names the `claude-runners` namespace twice: in the matcher and in `labels`. Replace both with your own namespace, and copy the alert for each further namespace. If your scrape targets have no `namespace` label, remove the matcher and the label, or the alert reads 0 and fires.

```yaml
- alert: ClaudeRunnersBelowFloor
  expr: (count(claude_code_self_hosted_runner_info{namespace="claude-runners"}) or vector(0)) < 2
  for: 10m
  labels: {severity: critical, namespace: claude-runners}
```